Staff at a regional newspaper grumble that the hosting company "isn't what it used to be." The IT manager needs something firmer than complaints when the contract comes up for discussion, and she isn't sure what to measure.

The `/vendor-review` skill in Anthropic's Operations plugin (repository anthropics/knowledge-work-plugins) names five performance metrics in its evaluation framework. The first is SLA compliance, meaning whether the vendor meets its service-level agreement. The others are support response times, uptime and reliability, feature delivery cadence (the pace at which the vendor ships features), and customer satisfaction.

These five give her a list for sorting the complaints and collecting evidence. Current performance data is one of the details that the skill asks for, so she can invoke `/vendor-review` with the host's name, say that this is a renewal decision, and provide what she has gathered under each metric.